An MCP app is a Model Context Protocol server with interactive UI widgets rendered in chat. It appears in two rows of the decision matrix in the `build-mcp-server` skill, part of Anthropic's `mcp-server-dev` plugin. A SaaS API with rich forms or pickers calls for a remote MCP app. A local desktop app with in-chat UI calls for an MCP app packaged as MCPB, meaning a local server bundled with its runtime. In both rows the recommended tool pattern is one tool per action.